A customer following a how-to guide may hit an error, and a customer reading a troubleshooting page may need the setup steps. A link in each direction covers both cases. The how-to article carries "If you encounter errors, see [Troubleshooting X]", while the troubleshooting article carries "For setup instructions, see [How to configure X]". Those two patterns are among the linking best practices of the /kb-article skill in the customer-support plugin of Anthropic's knowledge-work-plugins repository.